**Q: My client calls `resources/list` constantly. Does MCP tell me how long I can hold on to the answer?**

Yes, through `ttlMs`. In the Model Context Protocol 2026-07-28 schema, this field of the `resources/list` result is the server's hint for how many milliseconds the client MAY cache the response before fetching it again. It works much like HTTP Cache-Control max-age.

A positive value means your client SHOULD regard the result as fresh for that many milliseconds after receiving it, so `"ttlMs": 600000` gives ten minutes. A value of 0 means the response SHOULD be considered stale immediately, and the client MAY re-fetch every time it needs the list. Watch the unit, which is milliseconds and not seconds.